**Q: I build Workday Extend apps and spend most of my day in Claude Code. Is there any official way to connect the two?**

Yes. Workday Developer Agent for Claude is a plugin listed in the Claude plugin marketplace. It lets developers use Workday Developer Agent, which is Workday's agent for developing Extend apps, from the Claude Code CLI. With the plugin installed, you can build Workday Extend apps by making requests in Claude Code, and Claude passes the Extend work to Workday's agent. The marketplace listing describes its purpose as using Workday Developer Agent to build Workday Extend apps from the Claude Code CLI.